**I read that forcing tool use always costs around a hundred extra tokens. True for Claude Sonnet 4 on Google Cloud as well?**

Not for that model. On Claude Sonnet 4, Claude Opus 4 and Claude Opus 4.1, `tool_choice` barely changes the system prompt that is added automatically to enable tool use: 313 tokens for `auto` or `none`, and 315 tokens for `any` or `tool`. The gap is 2 tokens, whereas Claude Sonnet 5 goes from 354 to 474. The counts assume that at least one tool is provided. All three of those Claude 4 and 4.1 models are retired, except on Claude Models on Google Cloud (Google managed). Claude Opus 4.1 is also still on Bedrock.